Hannah is reviewing a junior colleague's first Zoom bot, much of it copied from published examples. She wants a few concrete review points that will keep it working when the Linux library changes version.

Four items from the resilient bot checklist in the Zoom plugin's Meeting SDK Linux guide fit her review:

- Always check capabilities before calling methods, as with `CanStartRawRecording()` before `StartRawRecording()`.
- Use heap memory mode for raw data.
- Detect the SDK version at compile time or at runtime.
- Test with the actual SDK headers, not documentation examples.

Heap mode is set during initialization in the guide's transcription pattern:

```cpp
init_params.rawdataOpts.audioRawDataMemoryMode = ZoomSDKRawDataMemoryModeHeap;
```

The header item applies directly to the copied code. The plugin is partner-built and is part of anthropics/knowledge-work-plugins.